**Tracking usage, costs, and tool activity across teams**

Admins who need to see how much their teams use Cowork, what that use costs, and what tool activity takes place were given a way to follow all three in early 2026. Anthropic provided this tracking by adding support for OpenTelemetry, which it announced on February 24, 2026 among its enterprise updates to Cowork and plugins.